**Enabled memory, but nothing gets saved**

*I added `memory_20250818` to my Claude API request and figured the files would be written on the server. All I got back was a `tool_use` block. Bug?*

That response is expected. The memory tool, available on Claude 4 and later models, is client-side: Claude asks for file operations, and your application is what performs them. The `tool_use` block is such a request, and nothing is read or written until your code acts on it. Memory lives entirely in your application, which means that you decide where and how the data is kept, using your own infrastructure. Write a handler that runs each requested command against your storage, restricts it to the `/memories` directory, and sends the outcome back in a `tool_result` block.